The written-consent skill in Anthropic's corporate-legal plugin (anthropics/claude-for-legal) starts from a stated premise: "Most routine board approvals don't need a meeting." It names five kinds of approval that happen by unanimous written consent instead. They are officer appointments, equity grants, bank authorizations, contract approvals above the officer threshold, and intercompany arrangements. The skill drafts such consents in the company's house format.